A seventh-grade teacher decides that the word problem all his students start from should be about a bake sale instead of a car wash. It appears in the plan and on three leveled sheets, and he doesn't want four slightly different versions.

Anthropic's k12-lesson-differentiation skill, in the anthropics/k12-teacher-skills repository, handles this with a set order for revisions. Before any revision turn, Claude re-reads `references/output.md`, which holds the hard requirements for every document's content. It then makes targeted edits to `differentiation.json` first, since that file is the common baseline the documents are made from. Content used across documents is edited in `shared`, once, and every document that pulls it follows identically. Only after the baseline is updated does Claude carry the change into the documents themselves.